**I fixed the `nullable` keyword in my strict tools. Deploy to all sessions at once?**

*Some users have threads that have been open for days, and we're migrating to Claude Sonnet 5.6.*

Apply the corrected tools to new conversations only. The schema fix is right, but it changes the tools in the request. When a request sends a thinking block back, the API checks that the tools preceding the block, along with the system prompt and messages, haven't changed. Swapping definitions in an ongoing thread can therefore fail the check, and Claude Sonnet 5.6 returns the "bound to a different conversation" 400 error by default. The same rule covers every migration fix that alters your tools, such as moving computer use to the `computer_toolset_20260801` toolset.